**`fresh-cases.json` in `modernize-verify`**

`fresh-cases.json` lists the outputs gathered by the fresh-input check of the Code Modernization plugin's `modernize-verify` command, which runs old and new code on inputs development did not use. Each case has `id`, `input`, `title`, `legacy`, `new` and `mask` fields, with paths relative to the file's folder:

```
{"cases": [{"id": "F01-out", "input": "F01", "title": "…", "legacy": "fresh/legacy/F01/out.txt", "new": "fresh/new/F01/out.txt", "mask": [...]}]}
```

The real outputs (records, reports, responses, not just a status line) go in `fresh/legacy/<id>/` and `fresh/new/<id>/`. The check writes only under `analysis/$system/equivalence/fresh/`, plus this file and `FRESH_EQUIVALENCE.json` beside that folder.